# Limits That Sit Outside the Zoom Meeting SDK Client

"Forum-Derived Top Questions (Meeting SDK)" is a reference file in the meeting-sdk skill of the partner-built Zoom plugin, which lives in Anthropic's knowledge-work-plugins GitHub repository. It collects the questions that developers repeatedly raise about the Zoom Meeting SDK across Web, Mobile, Desktop and Linux. Three of its topics have something in common: the behavior is partly decided somewhere other than the SDK's user interface.

Captions and transcripts are the first case. Developers ask how to enable captions, or report that the transcript still shows after captions are hidden. The file's answer pattern divides the problem into what host or account policy controls and what the SDK UI controls, and it calls out a constraint: some of these behaviors are server-side policy and are not fully suppressible from the SDK UI alone.

The waiting room is the second. Common questions concern turning it on or off, along with its notifications and UI behavior. Here the distinction runs between meeting settings, which belong to the host or account, and SDK client behavior. Auto-admitting participants or controlling admission likely requires host controls, and sometimes the REST API.

Raw data and raw recording form the third. Availability of raw data differs from platform to platform, so an answer always begins by asking for the platform and SDK variant and whether the raw-data APIs in use are supported on that platform. If starting a raw recording fails for permission reasons, the file directs attention to required entitlements or features and to app or OS permissions.